The MCP Agents Interest Group, part of the Model Context Protocol (MCP) community, has coordination and documentation in its scope. When the agent use cases it evaluates raise questions about tasks, transport, events, skills, authorization, metadata, or external interoperability, it coordinates with the relevant groups. It also documents agent-backed MCP use cases, its findings, and any recommendations that it produces.